The `/cold-start-interview` skill sets up the litigation-legal plugin from Anthropic's GitHub repository anthropics/claude-for-legal. Its "What's connected?" step lists the systems the plugin can work with: a document management system or DMS (iManage), document storage (Google Drive, SharePoint, Box), Gmail, scheduled-tasks, contract lifecycle management or CLM (Ironclad), eDiscovery (Everlaw, Relativity, DISCO, Aurora), legal research (CourtListener, Descrybe, Trellis) and outside-counsel recommendations (TopCounsel). A user does not need all of them, since the core features work with file access alone.